**Looking for a token limit on an agent's advisor**

A developer who wants to set a token ceiling on advice, a limit on the number of consultations, or caching for the advisor will find no such option on the advisor in Claude Managed Agents. The configuration holds a type and a model:

```
"multiagent": {
  "advisor": {"type": "enabled", "model": ...}
}
```

This `multiagent` entry takes the place of the tool definition used by the Claude API's beta advisor tool. The options it leaves out are named `max_tokens`, `max_uses` and `caching`.